A freelance developer pasted his secret key straight into his Python script to get a tool-using chatbot running, and now he is about to push the folder to Git. The Python Model Context Protocol (MCP) client tutorial (docs version 2026-07-28) keeps the key out of the code. The client needs an Anthropic API key from the Claude Console, which goes in a `.env` file that Git is told to ignore:

```bash
echo "ANTHROPIC_API_KEY=your-api-key-goes-here" > .env
echo ".env" >> .gitignore
```

In `client.py`, the `python-dotenv` package loads the file's values as environment variables:

```python
from dotenv import load_dotenv

load_dotenv()
```

He replaces `your-api-key-goes-here` with his real key and deletes the hard-coded copy from the script. The `ANTHROPIC_API_KEY` must be kept secure.